**I've wired up plenty of OAuth flows. I'd expect the callback in the Zoom plugin's Hello World Zoom App to check state before it touches the token endpoint. Does it?**

It does. In this example from the partner-built Zoom plugin for Claude, the `/auth` callback returns 403 "Invalid state" when the returned `state` differs from the one in the session. Otherwise it POSTs to `https://zoom.us/oauth/token` with `grant_type=authorization_code`, `code`, `redirect_uri` and `code_verifier`, the random value saved in the session at install time. It authenticates with a Basic header holding the base64-encoded client_id:client_secret.

```javascript
if (state !== req.session.state) {
  return res.status(403).send('Invalid state');
}

const tokenResponse = await axios.post('https://zoom.us/oauth/token', null, {
  params: {
    grant_type: 'authorization_code',
    code,
    redirect_uri: process.env.ZOOM_APP_REDIRECT_URI,
    code_verifier: req.session.codeVerifier
  },
  headers: {
    'Authorization': 'Basic ' + Buffer.from(
      `${process.env.ZOOM_APP_CLIENT_ID}:${process.env.ZOOM_APP_CLIENT_SECRET}`
    ).toString('base64')
  }
});
```